**Why Claude asked the user about a step the developer wrote**

Users of a trip planner built on the Claude API report an odd pause. After a flight search, Claude says the results included a direction to sort by price and asks whether it should go ahead. The developer wrote that direction, so why the question? Most likely the application placed it in the same content as the flight data. Claude is trained to handle instructions arriving that way as potentially untrusted third-party content. The place to inspect is the `tool_result` block, which returns tool output to Claude and should hold just the data.